**If I write a federation rule too loosely, won't the Claude API just refuse it?**

Only in some cases. An issuer is the service that mints your workload's identity tokens, and some issuers, such as a hosted CI service's, serve many customers. On those, every Workload Identity Federation rule must name your own organization, project, or repository on that platform. A rule that doesn't would accept tokens from every customer of the issuer.

The API rejects that kind of rule on certain shared issuers, such as GitHub Actions and GitLab.com. For other issuers, don't rely on the check, and scope each rule yourself. On GitHub Actions, identify your repository with the `repository_id` claim.